**Q: Is there a way to check a Claude Code mod without opening a session? Starting Claude just to find out whether my code loads feels slow.**

Run the validator from your shell, giving it the mod's directory:

```bash
claude plugin validate ./first-mod
```

It shows the mod as Claude Code sees it, without starting a session or executing your code. The command checks the manifest, then applies to the source of the hooks module (the mod's JavaScript or TypeScript entry file) the same static analysis that Claude Code performs at load time. Success prints `✔ Validation passed`. A pass doesn't rule out every mistake: some misspelled event names, such as `tol.call`, get through validation and the mod then doesn't load. Mods need Claude Code v2.1.287 or later.